`allow_package_managers` and `allow_mcp_servers` give the sandbox extra outbound access in a Claude Managed Agents (beta) cloud environment with `limited` networking, but they add no hosts for the `web_search` or `web_fetch` tools. Those tools depend on `allowed_hosts`, the environment's host allowlist. When `allowed_hosts` lists no hosts, no `web_fetch` or `web_search` call returns a page or a search result.